`version_id` identifies one revision of an artifact (a versioned document, such as code or Markdown, that the assistant produced in a Claude Enterprise chat), and it is the value that the Compliance API's artifact content endpoint expects. Take it from an entry in an assistant message's `artifacts` array and don't pass the stable `id`. The reply is a JSON object and not a binary stream: `content` holds exactly that revision's text, while `title` and `artifact_type` describe the artifact.